The name of a group is recorded in the Claude Compliance API feed when the group is created, but not when it is deleted. A creation entry from `GET /v1/compliance/activities` holds both `group_name` and the tagged `group_id`, while a deletion entry identifies the group by `group_id` alone. Either event is logged whether it came from a role-based access control (RBAC) admin or from SCIM provisioning. The creation entry has type `group_created`, and the deletion entry has type `group_deleted`.